**Chat, Cowork, and Code all off with no Claude Desktop home**

**Chat in Claude Desktop**, **Cowork in Claude Desktop**, and **Code in Claude Desktop** are Claude for Government settings. Release 2026.11.05.1 made a breaking change for members with all three off and no **Claude Desktop home** chosen, where **Separate settings** counts as no choice. Claude Desktop 1.52386.0 or later kept Cowork on for them until November 9, 2026, 00:00 UTC (November 8, 7 PM Eastern). From then they may be asked to restart, after which the app has nothing to open for them. Earlier versions keep Cowork on.